Years ago someone copied a randomness setting from a tutorial into a warehouse's shift-handover summarizer, and no one remembers why. With the `anthropic` Python SDK 1.x in place, each call carrying it crashes with `TypeError`.

The sampling arguments `temperature`, `top_p` and `top_k` are gone from the 1.x method signatures. That covers `messages.create()`, `messages.stream()` and `messages.parse()`, the `beta.messages` counterparts of all three, and `beta.messages.tool_runner()`. Since nothing in the summarizer relies on the value, the standard fix applies, which is to delete the argument:

```python
# 0.x
client.messages.create(..., top_p=0.9)

# 1.x
client.messages.create(...)
```

One exception exists. Code that sends API version `2023-06-01`, pins a model that accepts the setting (such as Claude Sonnet 4.6) and visibly depends on it moves the value into `extra_body`. `messages.batches.create()` also differs: it raises nothing and forwards such keys from `params`.